Running Claude Code with no prompt for `rm` or `rmdir` on critical paths, such as the working directory itself, takes two steps in one shell: set an environment variable to `1`, then run `claude --permission-mode bypassPermissions`. In Windows CMD the first step is `set CLAUDE_CODE_EVEN_MORE_DANGEROUSLY_SKIP_PERMISSIONS=1`. Windows PowerShell uses `$env:CLAUDE_CODE_EVEN_MORE_DANGEROUSLY_SKIP_PERMISSIONS = "1"`. On macOS, Linux and WSL, enter `export CLAUDE_CODE_EVEN_MORE_DANGEROUSLY_SKIP_PERMISSIONS=1`. Claude Code v2.1.311 or later is required. Destructive deletes lose their safety prompt, so reserve this setup for an isolated environment whose contents are expendable.